**We keep one Managed Agents session alive for lots of jobs. Will it eventually run out of workflow runs?**

Not over its lifetime: a Claude Managed Agents (beta) session has no limit on how many dynamic workflow runs it starts in total. The cap applies to runs open at once, which is 10 per session by default, and idle runs count toward it. When the agent tries to start a run at that limit, the start is refused. The agent's tool call gets an error, no run is created, and a `workflow_run.error` event reports the refusal with `workflow_run_id: null` and `error.type: "max_workflow_runs_error"`. Make sure that your handler for this event accepts a null run ID. The server sets this cap, and your code can't raise it.